**My laptop has an AWS profile, `ANTHROPIC_AWS_API_KEY` exported, and code that passes access keys. Which one does the Claude Platform on AWS client actually use?**

The access keys that your code passes win, unless it also passes `api_key`. The beta SDK client for Claude Platform on AWS resolves authentication in this order (Python names; SigV4 is AWS Signature Version 4 request signing):

1. `api_key` argument, sent as an `Authorization: Bearer` header
2. `aws_access_key` plus `aws_secret_key` arguments, using SigV4
3. `aws_profile` argument, using SigV4 with that named profile
4. `ANTHROPIC_AWS_API_KEY` environment variable, sent as an `Authorization: Bearer` header
5. Default AWS credential provider chain, using SigV4

Anything passed at client creation outranks the environment variable. With no such arguments, an exported `ANTHROPIC_AWS_API_KEY` takes priority over the default chain.